**Models supported by Linked billing**

Linked billing, the beta Claude API feature that bills requests to a customer's own Claude organization, supports 20 models:

- `claude-fable-5-2`
- `claude-mythos-5-2`
- `claude-fable-5-1`
- `claude-mythos-5-1`
- `claude-fable-5`
- `claude-mythos-5`
- `claude-mythos-preview`
- `claude-opus-5-6`
- `claude-opus-5-5`
- `claude-opus-5`
- `claude-sonnet-5-6`
- `claude-sonnet-5-5`
- `claude-sonnet-5`
- `claude-haiku-5-5`
- `claude-haiku-4-5-20251001`
- `claude-opus-4-8`
- `claude-opus-4-7`
- `claude-opus-4-6`
- `claude-sonnet-4-6`
- `claude-opus-4-5-20251101`

Two of these IDs carry a date suffix: `claude-haiku-4-5-20251001` and `claude-opus-4-5-20251101`.